A researcher who applied for free Claude API credits and never received a reply may wonder whether the form was read. All entries do get reviewed. Silence is consistent with a submission that was not approved, because Anthropic cannot respond individually to unapproved applications given how many arrive. This is the response practice Anthropic follows for its AI for Science Program.